The List Workspaces For Service Account endpoint of the Claude API (`GET /v1/organizations/service_accounts/{service_account_id}/workspaces`) requires an OAuth access token that has the `org:admin` scope. Such a token can come from either of two places: a workload identity federation (WIF) rule, or this login command:

```bash
ant auth login --scope org:admin
```

Admin API keys are not accepted here, so a caller who holds only an Admin API key must first obtain the OAuth token.